A cycling club's event planner is a small Ruby app, and its author has a helper that builds file locations as ordinary strings such as `"routes/spring-tour.pdf"`. The plan is to pass that string directly to the call that uploads a file for Claude.

That would send the wrong thing. With the Files API in the Anthropic Ruby SDK (`client.files`, out of beta, SDK 1.64.0 or later), a plain `String` given to `client.files.upload` is uploaded as the file's contents. It is not opened as a path, so the uploaded file would hold the characters `routes/spring-tour.pdf` rather than the route guide. A file on disk has to arrive as a `Pathname`, here wrapped in `Anthropic::FilePart`:

```ruby
require "pathname"

location = "routes/spring-tour.pdf"
file = client.files.upload(
  file: Anthropic::FilePart.new(Pathname(location), content_type: "application/pdf")
)
```